**Q: For an invoice that came from Airwallex, the reminder should quote the Airwallex number, right? That's the system it lives in.**

A: No. The invoice-chase skill in Anthropic's small-business plugin tells Claude never to put Airwallex's own number in a reminder as the invoice number. Airwallex generates its own numbers, in the style `INV-XXXX-0002`, and they do not match the invoices in your ledger. The skill's reason is that the customer's copy of the invoice carries the ledger number. That ledger invoice number is stored in the Airwallex invoice's `metadata` when the invoice has it, which is also where the skill looks first when matching Airwallex invoices to the ledger.